**I added the sample tunneled server to a new agent, and its card says "Needs vault". I suppose I have to set up credentials before continuing?**

You can skip that for the sample. The `hello-mcp` server in the quickstart for MCP tunnels on Claude Platform (research preview) requires no authentication. When its MCP server card in the Claude Console shows **Connect** or **Needs vault**, ignore the label. With **Subdomain** set to `echo` and **Path** set to `mcp`, go on to select an environment and click **Create session**. This advice rests on the sample server being unauthenticated, so it applies to that quickstart server.